**The `model` value in a `modelPicker` row**

Every row in Claude Code's `modelPicker` setting (v2.1.242 or later), which customizes the `/model` picker, has a `model` value that is taken verbatim. It therefore accepts whatever the `--model` flag accepts: an alias such as `opus`, an Anthropic model ID, or a provider-format ID for Amazon Bedrock, Google Cloud's Agent Platform, Microsoft Foundry or an LLM gateway. The row's `label` is display text only and has no effect on which model Claude Code runs.

```json
{ "model": "us.anthropic.claude-opus-4-8", "label": "Opus (production)" }
```